**The `sre-agent/` breakout**

`sre-agent/` is a breakout in Anthropic's Agent SDK workshop (`anthropics/agent-sdk-workshop`), meaning an exercise in which you assemble an agent from pre-built tools and sub-agents and write its instructions. The agent in this scenario handles incident investigation, runbook execution and deploy correlation. It is a good match if your work is in observability, infrastructure or platform reliability.